**What should I check before swapping Opus 4.5 for the newest Opus?**

*Solo dev on the Claude API. Is it just "pick the highest number," or is there a gotcha?*

Claude Opus 5.6 (`claude-opus-5-6`) is the right default, with one check first. When Anthropic announced the retirement of Claude Opus 4.5 (`claude-opus-4-5-20251101`) on November 23, 2026, it told developers to move to Claude Opus 5.6. That model comes with a data retention requirement, so read it and confirm that your organization can meet it. The notice sent organizations that can't meet it to Claude Opus 5.5 (`claude-opus-5-5`). The two aren't listed as equals: 5.6 is the first choice and 5.5 is the alternative. The notice set the Claude API retirement date at January 22, 2027, so test your application on the replacement well before the retirement date.